The close-month skill of Anthropic's Small Business plugin instructs Claude to render the merged month-end close as one HTML artifact. Its look follows the house artifact style, which the skill references at `../../shared/artifact-style.md`. The artifact is meant to be additive: the chat recap and the packet files are still delivered, and the HTML page never takes their place.